**`latency_s`: what to record and what the scaffold skips**

`latency_s` holds a task's value, in each result row of a latency-focused eval hill-climb on a Claude-powered app, for the wait being optimized. For time to finish, it is the seconds the whole task took. For a first-token metric, it is the first call's value. The runner scaffold's version of the field excludes retry waits and failed attempts, so these are recorded separately whenever retries may be part of the slow tail.